Yuki runs analytics jobs with temporary AWS credentials, which come with a session token. Her three custom-named variables appear as placeholders in Claude Code's sandbox. She is unsure which variable's entry controls where requests get signed, and how the real token reaches AWS.

For a pair in Claude Code's `sandbox.credentials.awsPairs` (user or managed settings), the sandbox proxy can re-sign requests on the hosts listed in the access key ID entry's `injectHosts`. When the pair sets `sessionTokenVar`, the proxy sends the real token as `x-amz-security-token` on re-signed requests.

```json
{
  "sandbox": {
    "credentials": {
      "envVars": [
        { "name": "MY_KEY_ID", "mode": "mask", "injectHosts": ["s3.us-east-1.amazonaws.com"] },
        { "name": "MY_SECRET_KEY", "mode": "mask" },
        { "name": "MY_SESSION_TOKEN", "mode": "mask" }
      ],
      "awsPairs": [
        {
          "accessKeyIdVar": "MY_KEY_ID",
          "secretAccessKeyVar": "MY_SECRET_KEY",
          "sessionTokenVar": "MY_SESSION_TOKEN"
        }
      ]
    },
    "network": {
      "tlsTerminate": {},
      "allowedDomains": ["s3.us-east-1.amazonaws.com"]
    }
  }
}
```